**Limiting Claude Code to managed and admin-approved hooks**

A security team may want Claude Code to run no hooks other than managed ones and those an admin has approved. That behavior comes from the managed setting `allowManagedHooksOnly` with the value `true`. Claude Enterprise can deliver it as a server-managed setting from the admin console or as an endpoint-managed setting deployed to devices. Those channels don't merge: any keys delivered by the server cause endpoint-managed settings to be ignored, and `/status` reveals which source is active.

```json
{ "allowManagedHooksOnly": true }
```